# Design note: an async batch monitor built on the Anthropic Python SDK

**Purpose.** The service lists Message Batches (groups of Claude API Messages requests) for a dashboard and for a full export. It uses `AsyncAnthropic`, the async client of the Anthropic Python SDK.

**Full export.** Claude API list methods return paginated results, and the SDK retrieves additional pages automatically during iteration. The export uses `async for`, the async counterpart of the plain `for` loop used with the synchronous client:

```python
from anthropic import AsyncAnthropic

client = AsyncAnthropic()


async def export() -> list:
    all_batches = []
    async for batch in client.messages.batches.list(limit=20):
        all_batches.append(batch)
    return all_batches
```

**Dashboard view.** The dashboard needs control over page boundaries, so it works with page objects. Both the list call and `get_next_page()` are awaited, and synchronous code would drop `await`:

```python
async def preview() -> None:
    first_page = await client.messages.batches.list(limit=20)
    for batch in first_page.data:
        print(batch.id)
    print(first_page.last_id)

    if first_page.has_next_page():
        print(first_page.next_page_info())
        next_page = await first_page.get_next_page()
        print(len(next_page.data))
```

Here `data` contains the batches on the page and `last_id` is the next page cursor. `next_page_info()` shows the details that the next fetch will use.

**API version header.** The service leaves `anthropic-version` alone. The SDK attaches it without configuration, matched to the API version for the SDK's major version. Overrides exist, through `default_headers` on the client or `extra_headers` on a request, each taking a dictionary such as `{"anthropic-version": "My-Custom-Value"}`. They were rejected because replacing default headers might yield wrong types or other unexpected or undefined SDK behavior.